To make sure new files are locked with the right key, a developer at a car-wash membership app planned a nightly job that inspects each object in a customer's bucket. For transcripts and review files, the role policies already enforce this at write time.

In the Enterprise Frontier Safeguards (EFS) Terraform setup file for Amazon S3 on Claude Platform, each `s3:PutObject` statement of the transcripts and review roles includes:

```hcl
StringEquals = {
  "s3:x-amz-server-side-encryption"                = "aws:kms"
  "s3:x-amz-server-side-encryption-aws-kms-key-id" = aws_kms_key.retention.arn
}
```

A write through those roles must ask for SSE-KMS (server-side encryption with a KMS key) and name the bucket's key by its full ARN. The verify role differs: its probe writes under `verify/*` and `safeguards-data/verify/*` have no such condition. The customer gets these policies by running the **Connect storage** dialog box's file, never the published review copy.